**I came across a plugin called Klue in the Claude marketplace. Did Anthropic build it, since it has Anthropic's name on the badge?**

No, Anthropic is not the maker. The Klue plugin, which is listed among the plugins in the Claude marketplace on claude.com, is made by Klue, and its listing says so with the line "Made by Klue". The badge you noticed reads "Anthropic verified", and it is a separate label from the maker credit. So the listing carries two pieces of information about where the plugin stands: Klue is its author, and it is marked as Anthropic verified. The plugin's stated purpose is competitive research for Klue.